Up 1.7 points, flat, and down 7 points: those are the score changes Anthropic saw across three benchmarks when a working Claude model could call a second model for guidance. The gain, on an internal agentic-coding benchmark with Claude Opus 5.5 at `high`, sat at the edge of run-to-run noise and was the only case with frequent consultations. GPQA Diamond (Claude Haiku 5.5 or Claude Sonnet 5.5) was within noise, and the Chartography loss (Opus 5.5 at `low`) exceeded noise. Each figure compares the advisor strategy with the executor alone at equal effort.